The `quickdesign` skill sets confirmation gates, pauses before Claude spends credits, and keeps them in auto mode because paid AI generation is neither low-cost nor reversible. Before any video generation, Claude shows a plan summary covering Type / Model / Duration / Cost / Script. In normal mode it waits for an explicit "go". In auto mode it proceeds immediately while keeping the plan visible above the bash call, so the user can kill the task before the spend completes. The plan must arrive before the bash invocation, never after.